Coaches at a cycling team are already logged in to a training-plan web app. Its developer would like the app to pass that existing login along to the team's self-hosted Claude Managed Agents server, with no second sign-in.

The field for this is `audiences`, required in every `auth.issuers` entry (an OpenID Connect issuer whose tokens the server accepts). It lists the values that a token's `aud` claim can carry. Adding the app's client ID makes the server accept tokens that the app already holds.

```yaml
auth:
  issuers:
    - name: team-login
      issuer_url: https://login.example.com
      audiences: [training-plan-app-client-id]
      roles:
        - group: coaches
          role: user
```

First check where those tokens travel. The server accepts them from anyone who holds one, so list an application's client ID only if its tokens go nowhere else. If the training-plan app also sends them to another service, leave its client ID out.